**Decision Guide: Which Claude Plugin Fits the Matter?**

Anthropic's *Claude for the legal industry* guide describes plugins, installable packages aligned to a legal practice area. The type of matter points to the plugin.

**A vendor agreement, NDA or SaaS subscription needs review.** Commercial Legal reviews these against the playbook the user taught it and keeps separate positions for sales-side and purchasing-side work. Renewal tracking, escalation routing and translating findings for business stakeholders are also its jobs.

**A merger or acquisition is in diligence.** Corporate Legal extracts issues from a data room, builds disclosure schedules, drafts board consents, tracks the closing checklist and runs tabular review across hundreds of agreements. Its setup is modular, covering deals, board work, public company governance and entity compliance.

**The question concerns a worker.** Employment Legal is jurisdiction-aware. It reviews hires and terminations, classifies workers, tracks leave deadlines, runs investigations and drafts policies with state supplements.

**Intellectual property is involved.** IP Legal handles trademark clearance, freedom-to-operate (FTO) triage, cease-and-desist drafting and response, DMCA takedowns, open-source software (OSS) compliance, IP clause review, invention intake screening and portfolio tracking. Anthropic says it carries "loud guardrails" on anything that needs a specialist.

**The matter is a dispute.** Litigation Legal spans matter intake, portfolio tracking, legal holds, demand letters, subpoena triage, chronologies, deposition prep, privilege logs, claim charts and brief drafting. It adapts to in-house, firm associate or solo practice.